**What's `bedrock-mantle`? It turned up in our architecture notes with no explanation.**

It labels the Claude in Amazon Bedrock endpoint at `/anthropic/v1/messages`, which brought the Messages API to Amazon Bedrock as a research preview on April 7, 2026. The endpoint accepted the same request shape as the first-party Claude API and ran on AWS-managed infrastructure with zero operator access. During that preview it was offered in `us-east-1`, and access was requested from an Anthropic account executive. Those launch limits loosened on April 16, 2026, when Claude in Amazon Bedrock opened to all Amazon Bedrock customers, with Claude Opus 4.7 and Claude Haiku 4.5 available self-serve from the Bedrock console in 27 AWS regions.